**The `anthropic-cmek-client-us` principal**

`arn:aws:iam::915198916910:role/anthropic-cmek-client-us` is the principal in the `AllowAnthropicCMEKCrypto` statement of an AWS KMS key policy for an Anthropic customer-managed encryption key (CMEK). The statement allows this role two actions, `kms:Encrypt` and `kms:Decrypt`, and sets `Resource` to `"*"`.

```json
"Effect": "Allow",
"Principal": {
  "AWS": "arn:aws:iam::915198916910:role/anthropic-cmek-client-us"
},
"Action": ["kms:Encrypt", "kms:Decrypt"],
"Resource": "*"
```

In the workspace-limited statement, a `Condition` block on organization and compartment IDs follows these fields.